`userdata.get(...)`, from the `google.colab` package, reads values stored in Google Colab secrets. The March 2024 Claude Cookbook tutorial on building a RAG system with Claude and MongoDB uses it in Python for three credentials: `HF_TOKEN` holds the Hugging Face token, `VOYAGE_API_KEY` holds the VoyageAI key, and `MONGO_URI` holds the MongoDB cluster URI. The Hugging Face token goes to the tutorial's own download function, which fetches a list of Parquet URLs and merges them into one DataFrame.

```python
from google.colab import userdata

hf_token = userdata.get("HF_TOKEN")
combined_df = download_and_combine_parquet_files(parquet_files, hf_token)
```